# Reference card: path fields and missing-file errors for each memory command

Claude's memory tool sends file commands that your application executes under `/memories`. Its error-handling patterns are similar to the text editor tool's, and every command has its own messages, whose wording differs slightly.

| Command | Fields to validate | Message when the target is missing |
| --- | --- | --- |
| `view` | `path` | `The path {path} does not exist. Please provide a valid path.` |
| `create` | `path` | Not applicable (existing file: `Error: File {path} already exists`; overwriting is also valid) |
| `str_replace` | `path` | `Error: The path {path} does not exist. Please provide a valid path.` |
| `insert` | `path` | `Error: The path {path} does not exist` |
| `delete` | `path` | `Error: The path {path} does not exist` |
| `rename` | `old_path`, `new_path` | `Error: The path {old_path} does not exist` |

No row is exempt from validation. Directory traversal means using a crafted path to reach files outside the allowed directory, as `/memories/../../secrets.env` does, and any command can carry such a path.

Safeguards to consider for each field:

1. Require the `/memories` prefix. The example above passes this test, so further checks are needed.
2. Refuse `../`, `..\\` and other traversal patterns.
3. Look for URL-encoded versions such as `%2e%2e%2f`.
4. Resolve the path to its canonical form and verify that it remains within the memory directory.

For the fourth check, rely on the path security utilities built into your language. In Python, `pathlib.Path.resolve()` produces the canonical path and `relative_to()` tests it against the memory root.